# Three capability checks in the Zoom Video SDK for Web, compared

The media stream of the Zoom Video SDK for Web, obtained with `client.getMediaStream()`, can be queried before HD video or screen sharing begins. The Zoom plugin's video-sdk/web skill in Anthropic's knowledge-work-plugins repository uses three such queries, and each answers a different question.

| Method | What it tells the app | What the app does next |
|---|---|---|
| `stream.isSupportHDVideo()` | Whether 720p is supported | Calls `stream.startVideo({ hd: true })` only if it is |
| `stream.getVideoMaxQuality()` | The maximum video quality, as a number | Reads the number against the quality scale |
| `stream.isStartShareScreenWithVideoElement()` | Which element type screen sharing uses | Passes a video element or a canvas element to `stream.startShareScreen()` |

The first check acts as a gate. When 720p is not supported, the HD call is not made.

```javascript
const hdSupported = stream.isSupportHDVideo();
if (hdSupported) {
  await stream.startVideo({ hd: true });
}
```

The second returns a position on a five-level scale rather than a yes or no: 0 means 90P, 1 means 180P, 2 means 360P, 3 means 720P and 4 means 1080P.

The third is a fork, because screen sharing starts in both outcomes and only the argument differs. A true result means the app supplies a video element, cast as `video as unknown as HTMLCanvasElement`. Any other result means it supplies a canvas.

```javascript
if (stream.isStartShareScreenWithVideoElement()) {
  const video = document.getElementById('share-video');
  await stream.startShareScreen(video as unknown as HTMLCanvasElement);
} else {
  const canvas = document.getElementById('share-canvas');
  await stream.startShareScreen(canvas);
}
```